`ctx.fastmcp.name` and `ctx.read_resource(uri)` are two of the `Context` capabilities listed in Anthropic's mcp-builder Python guide (`skills/mcp-builder/reference/python_mcp_server.md` in `anthropics/skills`). `Context` is the object FastMCP can inject into a tool that declares `ctx: Context`. The first gives access to server configuration, specifically the server name; the second reads MCP resources by URI. The `advanced_search` example uses the name attribute:

```python
# Access server configuration
server_name = ctx.fastmcp.name
```